Priya runs support for a platform that resells Claude on Google Cloud's Agent Platform. A customer's Cloud Storage bucket won't pass verification, and her team has been guessing at the cause over email.

The Claude API reports the cause. Call the beta endpoint `GET /v1/user_profiles/{user_profile_id}/providers/google/data_controls` with `google-managed-data-controls-2026-09-01` in the `anthropic-beta` header. In the returned `BetaGoogleManagedDataControls` object, when `storage` is `enabled`, look at the region's entry under `storage.status` and read `failed_checks`, which the `pending`, `active` and `failed` statuses carry.

Each entry is a `BetaGoogleManagedStorageFailedCheck` with three fields. `check` identifies which check failed, such as `label_mismatch` or `grant_mismatch`, and Anthropic may add values. `message` explains what failed and, where the end customer can fix it, what to change. `role` names the kind of access involved when the check concerns an account that Anthropic uses to reach the bucket. Priya can pass the `message` text to the customer.